**An old script of mine calls Claude 1. I heard it was deprecated, but that only means discouraged, right?**

Deprecation was the first of two steps, and the second has also happened. Anthropic announced the deprecation of the Claude 1 models on September 4, 2024. On November 6, 2024, it retired the Claude 1 models, together with the Instant models. So Claude 1 is past the deprecated stage and has been retired since that November date. Your script needs to move to a Claude model that hasn't been retired, and the same applies to any code you have that still targets a Claude Instant model.